**Is Claude for Outlook out of testing yet, or is it limited to certain plans?**

Claude for Outlook is generally available on all paid plans. Anthropic announced this on December 16, 2026, in a post titled "Advancing Claude for Microsoft 365." With that release, the Outlook add-in joined Claude for Excel, PowerPoint, and Word, so Claude's add-ins for Microsoft 365 cover four applications.

The same announcement described changes to two of the other add-ins. Anthropic had redesigned redlining in Word, meaning the way Claude's edits appear as tracked changes, and it had improved how Claude builds decks in PowerPoint.